**Startup telemetry from Claude apps gateway before v2.1.227**

Product version, platform and similar details were reported as startup telemetry by the process hosting Claude apps gateway in Claude Code releases earlier than v2.1.227. That process is the Claude Code CLI, and later releases stopped sending telemetry to Anthropic from it. An operator whose gateway image pinned one of the earlier versions could switch the reporting off with one variable in the environment of the container: `CLAUDE_CODE_DISABLE_NONESSENTIAL_TRAFFIC=1`.